**Q: For `prompt_inputs_spec` in the Bedrock course's meal plan exercise, I assumed I should pass sample values like a height of 180. Is that right?**

No. `prompt_inputs_spec` maps each input name to a description of that input, not to a sample value. In Claude Academy's "Claude with Amazon Bedrock" course, the test data for the athlete meal plan prompt is generated in Python with the `generate_dataset` method of the course's `PromptEvaluator` class, where `evaluator` is an instance of it:

```python
dataset = evaluator.generate_dataset(
    task_description="Write a compact, concise 1 day meal plan for a single athlete",
    prompt_inputs_spec={
        "height": "Athlete's height in cm",
        "weight": "Athlete's weight in kg",
        "goal": "Goal of the athlete",
        "restrictions": "Dietary restrictions of the athlete"
    },
    num_cases=3
)
```

The key `"height"` is paired with the text `"Athlete's height in cm"`, and the other three inputs follow the same pattern. Setting `num_cases=3` asks for three test cases.